**A text adventure that loses the plot**

An indie studio runs a story game in which players chat with a language model narrator for hours. Late in a session the narrator contradicts earlier events, and very long scene descriptions are handled poorly.

The concept to check is the context window, meaning how much text a language model can look back on and reference as it generates. Its size matters in two ways. With a larger window, a model can process and respond to longer and more complex prompts. With a smaller one, the model might struggle to take in long prompts or to stay coherent across an extended conversation.

When building the narrator on the Claude API, the studio should compare the length of a typical session, including world notes and chat history, with the context window of the model it selects.